`vector_index` is the required name of the MongoDB Atlas vector search index in the March 2024 Claude Cookbook tutorial on RAG with Claude and MongoDB. The index lets queries typed into the chatbot be searched against records in the `hacker_noon_tech_news` collection. It is created in the Atlas JSON editor and covers the `embedding` path with 1536 dimensions and cosine similarity.

```json
{
  "fields": [{
    "numDimensions": 1536,
    "path": "embedding",
    "similarity": "cosine",
    "type": "vector"
  }]
}
```